**Q: Say I ask Claude why our checkout numbers fell. What happens next with the Fullstory connector, and can I check the answer myself?**

The Fullstory listing on the Claude marketplace names this kind of question directly: you can ask where checkout is leaking, why a metric moved, or how to reproduce a bug. Claude then works in three steps, according to the listing. It discovers your product's pages and elements, computes the relevant metric or funnel, and opens the sessions behind the drop. For verification, the listing says every answer links to Fullstory, so you can check the work in 1 click.